**Sale & Profit Check for Etsy: What the Plugin Is and What It Contains**

Sale & Profit Check for Etsy is a plugin listed in the Claude marketplace for people who sell on Etsy. Its purpose is to let a seller check profit before a sale goes live. The seller enters a discount, and the plugin shows three things: what each listing earns once Etsy fees and the seller's own costs are taken out, which listings would lose money at that discount, and how far the discount can go.

The plugin has two kinds of components. One is a connector, a link to an outside service. This connector is named Makebox and connects to mcp.makebox.ai. The others are skills, each of which handles one type of seller question. There are five of them:

- check-sale-profit
- choose-sale-dates
- find-discount-limit
- price-change-check
- profit-by-listing

Four of these skills deal with a sale or a change in price. The fifth, profit-by-listing, describes the shop as it is priced now. For each Etsy listing it shows profit and margin at the current price, after Etsy fees and cost. Profit here is the amount left over from a sale, and margin is that amount expressed as a share of the price. The results are ordered lowest first, so the listings that earn the least appear at the top. The marketplace listing says to use profit-by-listing when a seller asks which listings make money or wants a margin report.